At a university research lab, staff log in through the campus identity provider, and Claude Code uses that login to reach Google Cloud. This setup is in-app Workforce Identity sign-in: the developer signs in at the identity provider, and Google Cloud exchanges the provider's ID token for a Google Cloud token. Lab administrator Hana wonders why a postdoc's status screen shows the campus host but no name.

In Claude Code's `/status` output, the **Google Cloud sign-in** row for Workforce Identity shows `signed in` and the identity provider's host. The developer's sign-in name appears only if the ID token from the identity provider has one of these claims: `email`, `preferred_username`, `upn`, or `unique_name`. If the row says `signed in` with the host but no name, Hana should look at which claims the provider puts in its ID token.